The message thread helper, the `thread` request parameter and the tool runner's `thread` option exist only from certain Anthropic SDK releases onward. All three support message threads, a beta feature of the Claude Messages API. The minimum releases are Python `anthropic` 2.2.0, TypeScript `@anthropic-ai/sdk` 1.2.0, Go `github.com/anthropics/anthropic-sdk-go/v2` v2.2.0, Java 3.2.0, C# `Anthropic` 13.2.0, PHP 1.2.0 and Ruby 2.2.0. Earlier releases of these SDKs have none of the three.